**We run spend limits on a Claude apps gateway. What happens to enforcement while Postgres is unreachable, and can I block usage rather than let it go uncounted?**

By default enforcement fails open: during the outage inference still flows, and it is unmetered. To block it, set `enforcement.fail_closed_on_error: true` in the gateway's configuration. The gateway then refuses inference from signed-in developers with a `429` and the message `spend limit unavailable` until Postgres recovers. That refusal applies even while replicas still pass their readiness check, for instance during a readiness grace period set with `store.readiness_grace_seconds`. A grace period therefore won't keep developers working through a database outage once you have chosen to fail closed.